# Planning memo: a long-running repository audit on the Claude API

To the engineer picking this up: the agent will search a large codebase and summarize what it finds. Building any agent on the Claude API means choosing primitives, designing the tool surface, and deciding how to manage context and cost over long runs. Two proposals follow, one on cost and one on tools.

**Cost: set effort on purpose.** The effort parameter, `output_config: {effort: ...}`, controls how Claude weighs thoroughness against token efficiency. At lower effort, expect tool calls that are fewer and more consolidated, shorter preamble, and brief confirmations. That suits an unattended audit where nobody reads the running commentary. It is still a tradeoff, so review whether the findings stay thorough enough. Verify model support for the parameter first.

```json
{"output_config": {"effort": "medium"}}
```

**Tools: give searches their own names.** Most of this agent's calls only read. If we define `glob` and `grep` as dedicated tools, our harness (the code that handles Claude's tool calls) can mark them parallel-safe. Were the same searches issued through bash, the harness would have to serialize them, since it could not distinguish a safe `grep` from an unsafe `git push`.

**Keep the two levers apart when measuring.** Effort influences how many calls Claude issues and how much it writes around them. Tool design determines whether the harness may run those calls side by side. If a run feels slow, check which is at fault: too many calls points to effort, while searches queuing behind one another points to the tool surface.